An archived scheduled deployment in self-hosted Claude Managed Agents results from archiving its agent, because the server archives any scheduled deployment whose agent is archived. The remedy is a new scheduled deployment that uses an active agent. An active scheduled deployment behaves differently when its runs report an error. Its schedule keeps going, yet each run fails until you fix the error that the runs show.